**Q: I learn best from examples. What do good discernment-nudge prompts actually look like?**

The discernment-nudge skill in Anthropic's anthropics/skills GitHub repository gives one example for each of its three prompt types. The prompts are follow-up questions that Claude appends to an answer so that the user can send them back.

- Fact or figure: "How do these CPL estimates compare to benchmarks in my specific vertical?"
- Reasoning step or assumption: "Walk me through why you prioritized webinars over content — what assumptions does that rest on?"
- Missing context: "I didn't mention my state — does the security-deposit rule change by jurisdiction?"

Each one names something concrete: the estimates, the choice of webinars over content, or the state that the user never mentioned.